**Entry types in `state_changes` (Claude Messages API)**

Each entry in the `state_changes` array of a `browser_state` block has a `type` with one of four values. The `browser_state` block is the part of a `tool_result` in the Claude Messages API that describes the caller's browser after a browser toolset member call.

- `tab_opened`: the call opened a tab that remains open at its end.
- `download_started`: a file download began during the call.
- `download_completed`: a file download finished during the call.
- `download_failed`: a file download failed or was cancelled during the call.

```json
{"type": "download_started", "download_id": "d1", "url": "https://example.com/a.pdf"}
```